A Go service at a car rental company builds Claude's list of allowed hosts from a map, so the hosts come out in a different order on each run. Its author assumes that every run therefore submits a new-looking rule, yet the second run is refused as a duplicate.

The Claude Tag API, in beta for Claude Enterprise organizations only (header `anthropic-beta: experimental-claude-tag-2026-10-21`), calls these rules domain entries. Two entries in one Bundle are duplicates when their `match` and `action` are the same. In the Go SDK those fields are `Match` and `Action`, as in C#; the Rust SDK names the first one `request_match`.

The order of the lists inside `match` doesn't matter, so shuffled hosts still return `domain_already_exists` with status `409`. Since his request was an add, he uses the existing entry, whose ID is in `error.details.domain_id`.